Kwame lets an agent fetch from a handful of public package hosts on a machine that sits inside the company network. He wants none of those names ever to land on an internal server. Anthropic Sandbox Runtime (srt) does not deny private-use address space by default, because allow-listing an intranet hostname is legitimate. The setting for his case is `network.deniedResolvedAddresses`, a list of extra IP addresses or CIDR ranges that allowed hostnames must not resolve to. Entries may be IPv4 or IPv6, are written without brackets, and apply to any port:

```json
{
  "network": {
    "deniedResolvedAddresses": ["10.0.0.0/8", "172.16.0.0/12", "192.168.0.0/16", "100.64.0.0/10", "fc00::/7"]
  }
}
```

With this in place, srt's proxy drops any resolved address in those ranges before it dials an allowed hostname directly.